`created_at` and `updated_at` are read-only String attributes of the `anthropic_beta_bedrock_memory` data source in the Anthropic Terraform provider. Both are RFC 3339 timestamps: the first records when the memory was created, the second when it was last changed. For the author of that last change, look at `created_by` on the memory version that the data source's `memory_version_id` attribute references.

```hcl
data.anthropic_beta_bedrock_memory.example.created_at
data.anthropic_beta_bedrock_memory.example.updated_at
```